**Q: I had it in my head that `allowed_callers` only takes `"direct"` or `"code_execution_20250825"`. Is that the full list for the computer and text editor tools in Claude's beta Messages API?**

That list is two values short. On the `computer_20251124` computer use tool and on the `text_editor_20250124` and `text_editor_20250429` text editor tools, the optional `allowed_callers` array in the beta Messages API (`POST /v1/messages`) accepts four strings: `"direct"`, `"code_execution_20250825"`, `"code_execution_20260120"` and `"code_execution_20260521"`. The set is identical for all three tool definitions.

Since the field is an array, even one value goes in brackets, and you can list several:

```json
{
  "type": "text_editor_20250429",
  "name": "str_replace_based_edit_tool",
  "allowed_callers": ["direct", "code_execution_20260521"]
}
```